**Older MCP implementations and the handshake**

*Some of the Model Context Protocol servers we depend on implement `2025-11-25`. Does version negotiation work the same way there as in `2026-07-28`?*

It works differently. Model Context Protocol (MCP) revisions `2025-11-25` and earlier are handshake-based. In `2026-07-28`, every request declares its version via the `io.modelcontextprotocol/protocolVersion` key in its `_meta` field, and the server accepts or rejects each request on its own. For interoperability with servers and clients that implement the older handshake-based revisions, follow the Backward Compatibility part of the MCP specification. It applies whether the older party is the server or the client. MCP also permits clients and servers to support multiple protocol versions simultaneously.